**I keep hearing about an agent from Cresta that makes other agents. What's it called, and what did they build it with?**

Its name is Conductor. Cresta built Conductor, an agent that builds other agents, on the Claude Agent SDK. Anthropic's account describes the project as Cresta turning its CX (customer experience) expertise into an agent builder. Testing is ongoing as well: the Cresta team evaluates Conductor with every new Claude model. The story appears under the title "How Cresta turned CX expertise into an agent builder on the Claude Agent SDK."